# How to lay out a Zoom Meeting SDK project on Windows

The partner-built Zoom plugin in Anthropic's knowledge-work-plugins repository includes a skill, zoom-meeting-sdk-windows, for the Zoom Meeting SDK for Windows, a native C++ SDK that embeds Zoom meetings in desktop applications. These steps cover what the skill puts on disk before any code is written.

**Get the SDK.** Download it from the Zoom Marketplace (marketplace.zoom.us). The archive is named `zoom-meeting-sdk-windows_x86_64-{version}.zip` and has to be extracted.

**Arrange the app folder.** The folder holds the app's `.cpp` file, its `.vcxproj` file, `config.json` and an `SDK` directory. Inside `SDK` are `x64` and `x86` subfolders, and each of those has `bin` for DLL files and dependencies, `h` for header files and `lib` for `sdk.lib`. One `xcopy /E /I` command per architecture fills them:

```cmd
xcopy /E /I sdk-package\x64 your-project\YourApp\SDK\x64\
xcopy /E /I sdk-package\x86 your-project\YourApp\SDK\x86\
```

**Install dependencies with vcpkg**, the dependency manager the skill lists as a prerequisite. Clone it into `C:\vcpkg`, bootstrap it, integrate it, and install jsoncpp and curl:

```powershell
git clone https://github.com/Microsoft/vcpkg.git C:\vcpkg
cd C:\vcpkg
.\bootstrap-vcpkg.bat
.\vcpkg integrate install
.\vcpkg install jsoncpp:x64-windows
.\vcpkg install curl:x64-windows
```

**Write the credentials file.** `config.json` has four keys: `sdk_jwt` for the JWT token, `meeting_number`, `passcode` and `zak`. The skill shows placeholder values and leaves `zak` empty:

```json
{
  "sdk_jwt": "YOUR_JWT_TOKEN",
  "meeting_number": "1234567890",
  "passcode": "password123",
  "zak": ""
}
```